**Our internal tool isn't in the "Add a connector" list. Is Claude Tag limited to what's listed?**

No. The **Add a connector** list isn't the limit of what Claude Tag can reach. You can give Claude access to a service that doesn't appear there, and that includes a custom MCP server. Keep in mind that an MCP server you've set up in your personal claude.ai or Claude Desktop account isn't part of a channel's configuration. Claude Tag connectors apply per scope (a channel, a workspace, or the organization) and are set by an Owner or Claude Tag admin, or by a channel manager for their assigned channels, so bring the request to one of them.